A request ID is the unique identifier that the Claude API attaches to each response. It travels in the `request-id` header and has a form such as `req_018EeWyXxfu5pfWkrYcMdjWG`. Error response bodies carry the identical value in a field named `request_id`. Its practical use is in support conversations: including the ID when asking about a specific request helps the issue get resolved quickly.